**What a contractor needs before the first request**

A freelance developer has been hired by a law firm to build a dashboard of how much each Claude chat project gets used. Before quoting the job, he wants a checklist of what the firm must already have.

The data comes from the Get Chat Project Usage endpoint of the Claude API, `GET /v1/organizations/analytics/apps/chat/projects`, and it has two requirements. First, the endpoint is available to organizations on a Claude Enterprise plan, so he confirms the firm's plan. Second, the API key needs the `read:analytics` scope, a permission attached to the key, so he asks for a key that has it. The `anthropic-version` header is optional on this endpoint, and he can send it or leave it out.

```bash
curl https://api.anthropic.com/v1/organizations/analytics/apps/chat/projects \
    -H 'anthropic-version: 2026-10-21' \
    -H "Authorization: Bearer $ANTHROPIC_API_KEY"
```